`.permissionPolicy(...)` is a method on the `BetaManagedAgentsAgentToolsetDefaultConfigParams` builder in the Java SDK for Claude Managed Agents (beta). Given `BetaManagedAgentsAutoPolicy.builder().build()`, it selects the `auto` policy, under which a tool call can pause for your approval. The resulting object is passed to the agent toolset's `.defaultConfig(...)`. The `auto` policy is available from Java SDK 2.63.0 onward.

```java
var defaults = BetaManagedAgentsAgentToolsetDefaultConfigParams.builder()
    .permissionPolicy(BetaManagedAgentsAutoPolicy.builder().build())
    .build();

var toolset = BetaManagedAgentsAgentToolset20260401Params.builder()
    .defaultConfig(defaults)
    .addConfig(BetaManagedAgentsWebFetchToolConfigParams.builder().enabled(false).build())
    .addConfig(BetaManagedAgentsWebSearchToolConfigParams.builder().enabled(false).build())
    .build();
```